**What log-leave reads first**

The log-leave skill, which logs employee leaves in Anthropic's employment-legal plugin, tells Claude to begin by reading the plugin's configuration file:

```
~/.claude/plugins/config/claude-for-legal/employment-legal/CLAUDE.md
```

Two parts of that file matter at this step: the jurisdiction table and the Systems section. Later, Claude uses the jurisdiction table to look up the applicable leave entitlement, in hours or weeks, for the given leave type in the employee's jurisdiction.